**Q: I want to add my own rules to Claude Code's auto mode. Do I write regexes or `Bash(...)` patterns?**

Neither. The auto mode classifier reads its rules as natural language, and each of these three fields is an array of prose descriptions:

* `autoMode.hard_deny`: actions to block even when the user asks for them
* `autoMode.soft_deny`: destructive actions that user intent can clear
* `autoMode.allow`: exceptions to soft block rules

Include `"$defaults"` in each list to keep its built-in rules:

```json
{
  "autoMode": {
    "soft_deny": [
      "$defaults",
      "Never run database migrations outside the migrations CLI, even against dev databases"
    ]
  }
}
```

For tool-pattern-based hard blocks that run before the classifier, use `permissions.deny` instead.